**Q: Once Claude has triaged an incoming C&D with the ip-legal plugin, what happens next if the advice is to push back?**

That depends on the form of the pushback. In receive mode of the cease-desist skill from Anthropic's claude-for-legal repository, a recommendation to respond firmly leads Claude to offer to chain into `/ip-legal:cease-desist --send`, pre-populated with the response context. A recommendation to pre-empt the sender with a declaratory judgment (DJ) action or a TTAB cancellation is handled differently: the skill tells Claude not to draft it and instead to escalate to outside counsel, following the IP litigation row in your practice profile.